# Administrator Q&A: controlling claude.ai connectors in Claude Code

**What governs connectors in a cloud session?**
The cloud host passes claude.ai connectors (MCP servers set up in claude.ai) into the session. Your claude.ai organization settings apply, along with the allowlist and denylist settings that reach the session and any `managed-mcp.json` on the host running it.

**We denied a connector's URL. Why is it still present in cloud sessions?**
The host can supply the connector under another URL, which an allowlist or denylist entry may fail to match. Use an allowlist limited to managed settings that contains only your own servers, identified by `serverUrl` or `serverCommand`. Server-managed settings are one place to put it.

**Will that allowlist cover the Claude desktop app?**
Not in its local and SSH sessions, where the allowlist and `managed-mcp.json` leave connectors unfiltered. A denylist entry in managed settings can block a connector there from Claude Desktop v19.9903.0 onward.

**We set a tool to `blocked`, but a developer sees it in `/mcp`. Did it work?**
Yes, if it is labeled `turned off by your organization`. Sessions in which Claude Code fetches connectors itself, such as the terminal, still list the tool that way, while Claude Code keeps it out of Claude's own tool list.

**Who enables sending files to connectors?**
On Team and Enterprise plans, the file transfer beta needs an Owner to switch on **File uploads to connectors** under **Organization settings > Connectors**. Some organizations can't use file transfers at all.

**Does leaving that setting off stop uploads to Google Drive?**
No. An Owner can't use it to block uploads to Google Drive, Gmail or Microsoft 365.